**Setting and clearing reminders on Zoom Team Chat messages**

A reminder for a Zoom Team Chat message is created by POST `/chat/messages/{messageId}/reminder`, whose operation ID is `createReminderForMessage`. Sending DELETE to the same path runs `deleteReminderForMessage` and removes the reminder for that message. To see reminders, call GET `/chat/reminder`, named `listReminders`. Those three operations are the full Chat Reminder tag of the Zoom Team Chat API, as inventoried in the Zoom plugin's `team-chat.md` reference in anthropics/knowledge-work-plugins.